An engineering manager reading a plan on her phone taps a row in a call tree and nothing opens. In the html-plan plugin, a tap on a `doc-calls` row opens the code at that spot. The pack tool (`pack.mjs`, which bundles the page) embeds ±6 lines, but only when it can find the file, through `--root <repo>` or `ref="<sha>"`. That is why every row should carry `@ path:line`. A file that does not exist yet opens nothing.

For a new function going into an existing file, the html-plan skill says to cite the line it goes after. In either case, the important call should get a level-3 claim (the "Where?" level of the plan, which shows code) containing a sketch. When that `doc-claim` has `at="path:line"` matching the row, the tap opens the claim as well.